If scheduled tasks have stopped in a project on the new version of Claude projects and the project has become read-only, the organization's setting may be the cause. Both effects follow when a Team or Enterprise organization has the feature, a public beta, turned off. Some early access users are exempt from the read-only restriction. The setting to check is Projects.